**We generate long documents with Claude from a Python worker. A teammate says streaming only matters for chat UIs, so we can skip it. True?**

Streaming matters for backend jobs too. The streaming Messages API is the option to consider for longer-running requests, and a large `max_tokens` value without streaming is something to avoid. Some networks might drop idle connections after a period of time, and the request can then fail or time out without receiving a response from Anthropic.

The Anthropic Python SDK does set a TCP socket keep-alive option, which reduces the impact of idle connection timeouts on some networks. It lessens the problem and doesn't promise to remove it. Check as well whether your worker passes a custom `http_client` to the client, because that can override the keep-alive setting.